**Q: I'm reading through the commerce-agents merchant code, and it looks like the SQL check for the analysis tool sits in the same file as the analysis delegate's prompt. Is that correct?**

It is. The `analysis.py` module of the `merchant_agent` package in anthropics/commerce-agents defines the contract for the `run_analysis` tool. It contains the delegate's prompt and tools, `check_analysis_sql`, `cap_analysis_table`, and the metrics payload derived from an `AnalysisResult`.

Related pieces sit in other modules. `tools/registry.py` adds `run_analysis` to the tool contracts when `enable_analysis` is set, and `MerchantAgentConfig` in `config.py` holds the analysis settings and budgets. The `MerchantBackend` interface in `backend.py` includes the optional methods `execute_analysis_query` and `get_analysis_schema`.